To help Claude Opus 4.7 prioritize its work and wrap up gracefully, a developer can give it a token allowance for the whole agentic loop. Thinking, tool calls, tool results, and output all count against the allowance, and the model watches it fall as a running countdown. The amount is advisory. Sending the `task-budgets-2026-03-13` beta header was required when this feature, task budgets, entered beta on April 16, 2026.